**Which vaults does a Managed Agents session have?**

The vaults attached when a Claude Managed Agents (beta) session was created can be identified from the session object itself. Their IDs, for example `vlt_011CZkZDLs7fYzm1hXNPeRjv`, are collected in a top-level string array named `vault_ids`. A session created through `POST /v1/sessions` without any vaults reports an empty array there, so checking for zero entries tells a caller that none were supplied.